**Components as tools in the commerce-agents reference**

The GitHub repository anthropics/commerce-agents ships a Claude Code plugin called commerce-builder, and one of its skills, commerce-ui-tools, sets out the reference contract for presentation tools. Its subjects are server-side enrichment, suggestion chips, the event stream, progressive rendering, the built-in components of the shopping and merchant roles, and adding a vertical component. The skill loads when someone is building or reviewing how a commerce agent's output reaches a frontend.

At the center of the contract is one idea: a UI component is a tool. When the model calls it, the arguments express judgment, namely which ids to show, in what order, the reason or note attached to each, and what to compare on. Facts come from elsewhere. The server joins each title, price, image, metric value and change record from records that tools returned during the session, a step called enrichment, and as a result the frontend never renders a value that the model wrote.

Each component is described by a single spec, a `PresentationComponent` defined in `commerce_common/presentation.py`, with four parts:

| Part | Purpose | Location |
|---|---|---|
| tool name | what the model calls | the spec |
| `component` | the string the host renders | the spec |
| `payload_model` | validates the arguments | each role's `tools/presentation.py` |
| `enrich` | the hook that joins the facts | each role's `enrichment.py`, collected in `PRESENTATION_COMPONENTS` |

All of these specs go through one runner, `run_presentation`, in the same file. It takes a call that the executor has already validated, enriches it, and emits the `ui` event. The output then splits: the host alone receives the enriched payload, while the model reads the executor's `displayed_text` together with any notes from the hook.